Being more idiomatic, more robust, or clearer about a value that would fail anyway doesn't justify a new runtime check in the Anthropic SDK for Ruby. If the code could proceed without it, checking an API response (including a model's tool input) or type-checking input the caller's types cover, enforced or not, is an Important finding. Four cases fall outside: null-checking an optional value; a security or permission decision; a tool runner parsing tool input into the declared type; and reading an error body that may not be an object, where that would otherwise throw, with fields passed as-is. REVIEW.md in anthropics/anthropic-sdk-ruby sets this rule.